About 50–80 lines in total is the target length for the working-memory file `CLAUDE.md`, and tables are the recommended way to keep it compact. A second figure, about 100 lines, describes how lean the file is said to stay under a tiered lookup, where the `memory/` directory takes everything else and supports unlimited scale. Both numbers come from the memory-management skill of the productivity plugin in Anthropic's anthropics/knowledge-work-plugins repository.